**Decision guide: note, task, email or meeting in HubSpot**

An agent writing activity into HubSpot has to pick an engagement type, meaning one of the CRM objects that record calls, emails, meetings, notes and tasks. The questions below cover four of them, using the key properties listed by the hubspot plugin in Anthropic's `anthropics/claude-tag-plugins` repository.

**Is it only a piece of text to keep on record?** Choose `notes`. This type has the shortest list of key properties: `hs_note_body` for the text, plus `hs_timestamp`.

**Is it work whose progress needs tracking?** Choose `tasks`. The status is held in `hs_task_status`, with values such as `NOT_STARTED` and `COMPLETED`. A task is described by `hs_task_subject` and `hs_task_body`, and it also has `hs_task_priority`, `hs_task_type` and `hs_timestamp`.

**Is it an email message?** Choose `emails`. The subject line belongs in `hs_email_subject`, and there are two content properties, `hs_email_text` and `hs_email_html`. The remaining key properties are `hs_email_direction`, `hs_email_status` and `hs_timestamp`.

**Is it a meeting with a start and an end?** Choose `meetings`. Its span is set by `hs_meeting_start_time` and `hs_meeting_end_time`, and its result by `hs_meeting_outcome`. The description goes in `hs_meeting_title` and `hs_meeting_body`, and `hs_timestamp` completes the list.

The prefix of a property name shows which type owns it: `hs_note_`, `hs_task_`, `hs_email_` or `hs_meeting_`. The exception is `hs_timestamp`, which all four types share and which must be supplied when any of them is created.